**Product changes that reopen the question**

A release might start accepting links or file uploads, let users refine or lengthen a result with a prompt, or display Claude's output in a place that previously held only the company's own data. It might also introduce an API, a chat box, or a field for custom instructions. Before any of these goes ahead, Claude Platform requires a fresh decision on whether the offering is promptable (open-ended instructions and output) or non-promptable (either one reliably limited).